**Telling that an agent wrote a memory version**

To find out whether a change in a memory store came from an agent working in a session, look at the version's `created_by` field in the response of List Memory Versions (Claude API, beta). An agent's write has the shape `{"session_id": "sesn_...", "type": "session_actor"}`. The version doesn't record the API key that created the session, so the field shows who made the change rather than who is ultimately responsible. This author type is called a `session_actor`.